Dmitri maintains scripts for a small analytics team and prefers to keep his toolchain minimal. He wants to work on the Anthropic SDK for Python but doesn't want to add another dependency manager to his machine.

The anthropic-sdk-python repository normally uses `uv`, but its CONTRIBUTING.md offers an alternative for people who don't want to install it: a standard `pip` setup. There are three steps. First, Dmitri ensures he has the Python version specified in the `.python-version` file. Second, he creates a virtual environment in whatever way he likes. Third, he installs the dependencies:

```sh
$ pip install -r requirements-dev.lock
```

The version check falls to him here, because automatically provisioning the expected Python version is what `uv` would otherwise have done.